Check files is the setting that enables file checks for Inference hooks on Claude Enterprise. An Owner turns it on in Organization settings > Data and privacy > Inference hooks. File checks are a beta feature that is off by default, and they let the organization's endpoint allow or deny files uploaded in chats and classic projects in claude.ai before Claude stores them.